**Receiving, awaiting and stopping async page items in anthropic-sdk-java**

An asynchronous listing in Java raises three needs: handling every item, knowing when the last one is done, and quitting partway through. Version 2.0.0 of Anthropic's Java SDK, released 2025-05-22, gave each need its own method as part of a breaking change. Per-item callbacks come from `.subscribe(...)`, the completion future comes from `onCompleteFuture()`, and an early stop comes from `.close()`. All three are called on the `AutoPagerAsync` object that is returned.

```java
// stop auto-paginating before the end; pager is an AutoPagerAsync
pager.close();
```